**Getting 401s and signature errors from the Zoom Meeting SDK on Windows. Where do I look?**

The fast decision tree in the Zoom plugin's Meeting SDK Windows runbook points to three suspects for 401 or signature errors: the backend signature claims, time skew, or an app credentials mismatch. The signature in question is the Meeting SDK signature/JWT, which the runbook lists as generated by the backend, and the app credentials are the Meeting SDK Client ID and Secret. So review the claims your backend puts in the signature, check for clock skew, and confirm that the credentials match. The runbook is part of the partner-built Zoom plugin for Claude.